Finding items that are about to run out and seeing stock balances in real time across warehouses are two inventory tasks that Bling ERP users can handle from Claude. The plugin that provides them is Bling MCP, a Model Context Protocol connector listed in the Claude marketplace. Its stock-related tools include `createStock` and `getStockBalance`, and its listing groups these tasks under Inventory Management.